`TextBlock`, `ToolUseBlock` and `ThinkingBlock` are block types that can appear in `$message->content`, the polymorphic array on a Claude API response in the Anthropic PHP SDK. Position alone does not tell the code which type it holds. The access below throws whenever the first block is something other than a `TextBlock`:

```php
echo $message->content[0]->text;
```

One such case is extended thinking, where a `ThinkingBlock` comes first.